Her sandboxed link checker visits several hundred allowed hosts in one run, and a web developer asks whether the proxy creates a new key for every site and holds on to every certificate it makes.

It does neither. When `network.tlsTerminate` is set, Anthropic Sandbox Runtime (srt) decrypts tunnels in its own process and mints a leaf certificate, the certificate presented to the client for a host name. Those leaf certificates do not each get their own key: they share one key per CA (certificate authority). The proxy also does not keep them all. It keeps the certificates of the 256 most recently used host names, so a run that touches more names than that holds only the latest 256.